**Comparing the Finance, Data and Bio-Research Plugins**

Three of Anthropic's plugins in anthropics/knowledge-work-plugins can be told apart by the work they do and by their connectors. A connector wires Claude to an external tool that a role depends on, such as a CRM, a project tracker, a data warehouse or a design tool, and it does so via MCP servers.

| Plugin | Work it covers | Connectors |
|---|---|---|
| finance | Preps journal entries, reconciles accounts, generates financial statements, analyzes variances, manages close, supports audits | Snowflake, Databricks, BigQuery, Slack, Microsoft 365 |
| data | Queries, visualizes and interprets datasets: writes SQL, runs statistical analysis, builds dashboards, validates work before sharing | Snowflake, Databricks, BigQuery, Definite, Hex, Amplitude, Jira |
| bio-research | Connects to preclinical research tools and databases (literature search, genomics analysis, target prioritization) to accelerate early-stage life sciences R&D | PubMed, BioRender, bioRxiv, ClinicalTrials.gov, ChEMBL, Synapse, Wiley, Owkin, Open Targets, Benchling |

Finance and data overlap on three connectors: Snowflake, Databricks and BigQuery. They part ways on the rest, with finance adding Slack and Microsoft 365, and data adding Definite, Hex, Amplitude and Jira. Their tasks differ as well. Finance handles accounting work such as reconciliation and the close, while data handles queries, statistical analysis and dashboards.

Bio-research shares no connector with either of the other two. Its ten connectors, from PubMed to Benchling, serve early-stage life sciences R&D.